**I'm changing one small thing in the Claude Code base action. Do I have to run the whole test suite every time? I assumed `bun test` was all or nothing.**

No, you can run just one test file. In the Claude Code base action, which lives in the `base-action` directory of anthropics/claude-code-action, you pass the path of the test file to Bun after `bun test`. The base action's CLAUDE.md gives this example for testing a specific file:

```bash
bun test test/prepare-prompt.test.ts
```

That command targets `test/prepare-prompt.test.ts`, and another test file's path goes in the same position. Plain `bun test`, with no path after it, is the general command for running the base action's tests.